**Sorting overnight failures by HTTP status**

Every morning, an on-call engineer named Rashid sees that some nightly agent jobs failed. His logs record only that an error occurred, so he cannot tell a 429 from a 500 without rerunning the job. The jobs use the Claude Agent SDK for Python.

Version 0.1.76 added `api_error_status` to `ResultMessage`, typed `int | None`. It surfaces the HTTP status code from failing API calls, for example 429, 500 or 529, and it provided a safe-to-log field for classifying API failures when `is_error=True`.

```python
def log_failure(result: ResultMessage):
    if result.is_error:
        print("API status:", result.api_error_status)
```

Because the type allows `None`, Rashid's dashboard counts failures per status code and keeps a separate bucket for results that carry no code.